# Questions before installing the Code Modernization plugin

**What is it?** `code-modernization` is a Claude Code plugin from Anthropic's `claude-plugins-official` marketplace. Aimed at legacy code, it returns an understanding of the system, a plan for the user's approval, modernized code, and proof of matching behavior between new and old.

**How is it installed?** Claude Code is a prerequisite. The command is:

```
/plugin install code-modernization@claude-plugins-official
```

**Will it use a lot of capacity?** On a large system it can, because certain steps start many agents simultaneously. The README's advice is to pilot on a single module or unit, not the entire estate.

**Does it change the legacy code?** No. Its commands write to two places, `analysis/<name>/` and `modernized/`, where `<name>` is the label chosen for the system. The one exception is a build check, whose output lands where the build usually writes it.

**Is that checked?** Yes. The verification command, `modernize-verify`, confirms by file times that the legacy source is untouched, and it does so without executing anything inside the analyzed tree.

**Can the reported test counts be trusted?** During verification the plugin deletes build output and runs the complete suite again from clean. Numbers come from the test runner's own result files or from a saved log, and a figure the command simply typed in is ignored. A run in which no tests executed, or in which they were skipped, counts as failed.

**Where do the findings go?** Each command updates `analysis/<name>/REPORT.html`, one page that gathers everything found so far and can be opened or shared.